**Q: I ran `claude update` in my terminal, yet the VS Code extension still complains that Claude Code is too old. What gives?**

You updated a different copy. For the `claude_code_version_too_old` error, the API checks the version reported by the Claude Code binary that made the request, and the VS Code extension bundles its own binary. Update the binary that sent the request, then start a new session.

Outside a self-hosted environment, the method depends on where the binary came from:

- **A Claude Code you installed:** run `claude update`.
- **The Claude desktop app:** update the app.
- **The binary bundled with the VS Code extension:** update the extension.

For you, that means updating the extension and opening a new session.